Before adding twenty new build machines for Claude Code sessions, Yuki, a DevOps engineer, wants to see which joining keys have been issued for the pool and when they run out. Her notes are a year old.

Those keys are registration keys, which runners present to join a self-hosted runner pool. The Compliance API activity feed records a `claude_code_runner_pool_secret_minted` activity when one is minted:

```
GET /v1/compliance/activities?activity_types[]=claude_code_runner_pool_secret_minted
```

Each activity carries a `jti` and the `runner_pool_id`, plus an optional `expires_at` and an optional `label`, the label the key was minted with. Yuki can group the entries by pool and read the expiry and label where they are present. The key itself is never recorded, so the feed can tell her that a registration key was minted but cannot supply the value her new machines must present.